**The API knows the request, not the repository**

After an app on Claude Haiku 5.5 strips a per-turn reminder, later thinking blocks fail the preserved-thinking check, yet neither the response body, the headers nor the 400 text from the Claude API points to the responsible line. Scanning the codebase reveals who made the edit. Diffing one request against the next reveals its content. The position inside the request comes from `pattern` and `changed_validated` in the `anthropic-thinking-prefix-mismatch` header, which Anthropic has not published and which should be used if present but never depended on.